**The scvi-tools troubleshooting reference in Anthropic's Bio-Research plugin**

`bio-research/skills/scvi-tools/references/troubleshooting.md` is a reference file in the scvi-tools skill of the Bio-Research plugin, which lives in Anthropic's GitHub repository anthropics/knowledge-work-plugins. The file is a consolidated guide for diagnosing and resolving common problems across scvi-tools models. Its topics include training issues (NaN loss, failure to converge, overfitting), batch integration issues (batches that don't mix, over-correction, one batch dominating clusters) and problems specific to five models: scANVI, totalVI, PeakVI, MultiVI and DestVI.